**I've always put slash commands in `commands/`. Is that still the recommended way for a new Claude Code plugin?**

For new work, write skills instead. A command is one Markdown file in the plugin's `commands/` folder that the user runs by name, and it is the older format. A skill, a `SKILL.md` file in its own directory under `skills/`, runs by name in the same way and can also carry supporting files in that directory.

Keep `commands/` for files you already have. They take the same frontmatter as a skill, like this `about` command, which runs as `/my-plugin:about` in a plugin named `my-plugin`:

```markdown
---
description: Summarize the repository
---

Summarize what this repository does in three sentences.
```